**I'm new to the Claude API and my agent runs with no caching at all. How much could caching plus smaller inputs realistically save me?**

One measured reference point is 88%. Anthropic's triage job, in which an agent on Claude Sonnet 5 labels 20 issues, cost $3.36 USD a run with prompt caching switched off. The same job with prompt caching on and input trimming applied (image resizing and tool search) cost $0.42 USD a run. That is an 88% saving from the rounded costs, and 87.5% from the unrounded means.

Caching did most of the work: with caching on and nothing trimmed, a run already cost only $0.57 USD. These numbers describe that particular job at Claude Sonnet 5's list prices.